Skill 9 (Meta-Framework), a reference file of the scientific-problem-selection skill in Anthropic's bio-research plugin, states the belief behind its workflow directly: "The highest-leverage work in science is choosing the right problem." It adds that investing in systematic planning pays dividends for years. Among the outcomes of the workflow, the one it ranks as most important is the researcher's confidence of working on a well-chosen problem that has been rigorously planned.